**Briefing: the Botify plugin in the Claude marketplace**

Botify is listed as a plugin in the Claude marketplace at claude.com/marketplace/plugins/botify, where an "Add to Claude" link is offered. The plugin is built around Botify MCP, a connection that uses MCP (the Model Context Protocol) to let AI assistants call Botify's tools.

Botify's listing opens with the company's own argument: "Your work is moving into AI tools. Your Botify data should move with it." According to Botify, Botify MCP links the assistants a team already uses straight to Botify. ChatGPT and Claude are named, along with assistants a company runs itself. The benefit Botify claims is that anyone on the team can get answers and finish work without opening the Botify platform.

Two skills ship with the plugin, each a set of instructions for a particular kind of work:

- botify-mcp covers how to call Botify MCP tools correctly.
- botify-tables-sql covers querying Botify's data warehouse.

The second skill is the route to stored data. It reaches the warehouse through the Botify MCP tools whose names begin with tables_ (written as tables_*), and the queries are written in BigQuery Standard SQL. Four kinds of data are listed for the warehouse: crawl, logs, Search Console and AI visibility. The results are then put to use for SEO (search engine optimization) and for GEO (Generative Engine Optimization).